A misaligned timestamp is a hole in the data, yet it looks like a value. For that reason, time counts as a matter of correctness, not formatting, in Anthropic's Claude for Manufacturing plugin, and aligning timestamps across a plant's systems is ranked as the build's highest-risk correctness issue. That ranking comes from the plugin's shared file `absent-is-not-zero.md`, in the anthropics/claude-plugins-official repository on GitHub, under the heading "Time is a correctness problem, not a formatting one."